**Keeping a read-only Ruby MCP tool from being labeled destructive**

A tool that only reads data gets described as destructive and not idempotent if it relies on the defaults of the `mcp` gem, the Ruby SDK for the Model Context Protocol. Those defaults fit tools that write, and the gem sends the full set of four hints to hosts. The fix is to set each one by hand, namely `read_only_hint`, `destructive_hint`, `idempotent_hint` and `open_world_hint`. For a tool reading from an outside service:

```ruby
annotations(
  read_only_hint: true,
  destructive_hint: false,
  idempotent_hint: true,
  open_world_hint: true
)
```